Two Claude Console workspaces are open on a sailing-logbook developer's screen, and she must pick one for her iPhone app, which will call Claude from the device with no API key. One of them has Anthropic Human Review turned off.

That setting rules it out. App Attest, the method that lets genuine installations of an iOS or macOS app call the Claude API, doesn't work in a workspace with Anthropic Human Review turned off. She needs the other one.

She makes the choice while creating the app integration at `platform.claude.com/keys/app-integrations`, in the **Workspace** dropdown menu. The selected workspace is billed for the app's usage. An app integration belongs to exactly one workspace, and that workspace can't be changed later. Her app then authenticates through the Claude for Foundation Models Swift package, which is in beta and requires the OS 27 betas.